**So, my chat app interrupts the agent, and to be safe I resend whatever the user typed that hadn't been answered yet. Now Claude seems to see some messages twice. How do I decide what to resend?**

Base the decision on the interrupt receipt. In the TypeScript Agent SDK, `interrupt()` resolves with an `SDKControlInterruptResponse` on Claude Code v2.1.205 or later, and its `still_queued` array lists the UUIDs of user messages that were pending when the interrupt arrived.

Any message in that list that you don't cancel becomes part of the conversation, whether or not Claude responds to it. Resending such a message is what produces your duplicates. Only messages enqueued with a UUID show up in the list.